Lucía has inherited an inventory system and wants Claude Code to know how it is built and tested. She opened a blank document to describe the project, then stalled, because she is still learning the layout herself.

The `/init` command in Claude Code writes the first draft for her. In the project, she types:

```
/init
```

Claude explores the codebase and drafts a `CLAUDE.md`, the markdown file that Claude Code reads automatically at the start of every session. The draft covers build commands, test commands, an overview of the structure and any conventions that Claude detects. It is still a draft, so Lucía should review it, remove anything inaccurate and then commit it. The whole job takes about five minutes, and her later sessions in that project begin with the file already read.